# Three failure cases in Brand Voice discovery, compared

The discover-brand skill belongs to Brand Voice, a Tribe AI plugin for Claude Cowork. It searches connected platforms (Notion, Confluence, Google Drive, Box, Microsoft 365, Figma, Gong, Granola and Slack) for brand materials such as style guides, pitch decks and templates. Its error-handling rules cover three cases, and each gets a different response.

| Condition | What the skill tells Claude to do |
|---|---|
| Zero platforms are connected | Inform the user which platforms the plugin supports and how to connect them |
| All searches return empty results | Flag the discovery as "low coverage", and suggest providing documents manually or checking platform connections |
| A connected platform returns permission errors | Note the gap and continue with the other platforms |

The cases differ in scope. With nothing connected there is nowhere to search, and the response is an explanation of supported platforms and connection steps. When searches run but every one comes back empty, the result is labelled and the user is given two suggestions. A permission error concerns the platform that returns it, and discovery carries on elsewhere with the gap recorded.

Detail on how searches are built and how their results are judged lives in two reference files that the skill points to. `references/search-strategies.md` contains platform-specific search queries, query patterns by platform, and tips for maximizing discovery coverage. `references/source-ranking.md` contains source category definitions, ranking algorithm weights, and triage decision criteria.